**`auto mode's check had no usable answer` and `gave no verdict`**

These Claude Code messages can appear in an auto mode test session behind an LLM gateway even when the **Auto mode server** row in `/status` reads `Enabled` before the first prompt and again after Claude's reply. In that combination, investigate the gateway in order. Start with timeouts or buffering that cut responses short. After that, examine anything that rewrites the response body. The cause can also lie outside the gateway, with a hook as one example.